`azure-identity` is the Azure Identity library that a Python project adds when it authenticates to Claude in Microsoft Foundry with Microsoft Entra ID. It is installed next to the main `anthropic` package, which is the one Anthropic package needed for Foundry in Python. Across languages, Anthropic's client SDKs handle Foundry with either a platform-specific package or a platform-specific client class.

```bash
pip install -U "anthropic"

# For Entra ID authentication, also install the Azure Identity library
pip install azure-identity
```